An old manual's address on a sewing machine maker's site is approved everywhere, yet a repair-café agent gets an error when it opens the link. In a browser, that address forwards to the maker's new parent company.

The redirect is the thing to check. In Claude Managed Agents sessions (beta header `managed-agents-2026-04-01`), `web_fetch` follows the organization's web fetch settings on the Capabilities page of the Claude Console. Once the organization sets allowed or blocked domains there, the requested URL must pass both that list and the agent's per-tool `allowed_domains` or `blocked_domains`, and so must any URL a redirect leads to. A call for a URL that any list excludes returns an error result to the agent. The parent company's host therefore needs to be permitted by both lists.

If an administrator turns web fetch off, calls also return an error result, and the session continues.